**`TransportSecuritySettings` in the MCP Python SDK**

`TransportSecuritySettings` defines which hosts and browser origins a Python Model Context Protocol (MCP) server accepts, through its `allowed_hosts` and `allowed_origins`.

```python
from mcp.server.transport_security import TransportSecuritySettings
```

Beyond localhost, pass the object to `mcp.run` as `transport_security`, together with `host`. If `host` changes and the object is left out, the SDK checks neither `Host` nor `Origin`. A host entry must equal the `Host` header exactly, port included if there is one, and an origin needs its scheme. An entry ending in `:*` accepts any port.